# Lab exercise: import a workspace with the Anthropic Terraform provider

**Goal.** Put an existing Claude Platform workspace under Terraform management, then identify what generated configuration omits for other resource types.

**Step 1: initialize.** Run `terraform init`. It selects the newest provider release and records it in `.terraform.lock.hcl`. Commit the file, so that your lab partner's machine uses the same release until `terraform init -upgrade` is run.

**Step 2: declare the import.** The import ID for each resource type appears on its reference page in the Terraform Registry.

```hcl
import {
  to = anthropic_workspace.research
  id = "wrkspc_01AbCdEf23GhIj"
}
```

**Step 3: generate the resource block.**

```bash
terraform plan -generate-config-out=generated.tf
```

**Step 4: fill the gaps in `generated.tf`.** Which gaps you have depends on what you imported.

| Missing value | Reason | Where it goes |
|---|---|---|
| Secrets | Can't be imported | Write-only arguments, named with a `_wo` ending, of vault credentials and of a deployment's GitHub repository |
| Skill files | Can't be imported | Each skill's `file` blocks |
| URLs | Sensitive, so left `null` | Each agent's `mcp_servers`; vault credentials' `mcp_server_url` and `token_endpoint` |

**Step 5: finish.** Check the result with `terraform plan`, then complete the import with `terraform apply`.

**Extension.** Suppose you import an `anthropic_beta_telemetry_destination`, which sends request headers to your observability platform, such as that platform's API key. Its generated block has no `headers_wo`, because the API never returns header values. The destination keeps its headers regardless. To bring them under Terraform, set `headers_wo` together with a new `headers_wo_version` in one apply.